During grading of a long market report, Priya's operations dashboard goes quiet, and her on-call teammate can't tell whether the check is still working or has hung. Their stopgap is a timer that pages someone whenever grading feels slow.

Claude Managed Agents on Amazon Bedrock (beta header `managed-agents-2026-04-01`) offers a better signal. An outcome evaluation cycle, in which a grader checks the deliverables against a rubric, opens with a `span.outcome_evaluation_start` event and closes with a `span.outcome_evaluation_end` event. While the cycle is in progress, the session emits a periodic heartbeat, the `BetaManagedAgentsSpanOutcomeEvaluationOngoingEvent` object. Its purpose is to separate an evaluation that is actively running from one that is stuck.

Priya's dashboard can show "grading" for as long as heartbeats keep arriving between the start and end events.